A help desk widget for a bicycle rental company shows Claude's answers live over raw HTTP. The developer's code decides that an answer is finished when nothing has arrived for two seconds, and it has no record of why generation stopped or how long the output was.

The last two Server-Sent Events of a Claude Messages API stream (a request with `"stream": true`) give her all three things:

```
event: message_delta
data: {"type":"message_delta","delta":{"stop_reason":"end_turn"},"usage":{"output_tokens":12}}

event: message_stop
data: {"type":"message_stop"}
```

The `message_delta` event carries the stop reason in `delta.stop_reason` and the output token count in `usage.output_tokens`. In this example they are `end_turn` and 12. After it, `{"type":"message_stop"}` ends the stream. She removes the timer, records both values when `message_delta` arrives and marks the answer complete on `message_stop`.